# Troubleshooting: the Claude Code GitHub Action did not act

The Claude Code GitHub Action (`anthropics/claude-code-action`) runs Claude Code in GitHub workflows. The entries below cover runs that never start, runs that fail early, and permissions that seem to be missing.

**No runner started after a comment.** Check whether the job has this condition:

```yaml
if: contains(github.event.comment.body, '@claude')
```

A comment without `@claude` does not satisfy it, so no runner starts. Deleting the condition does not make Claude answer such comments, since the Action looks for the trigger phrase on its own before it responds.

**The run failed before Claude began.** Two checks examine the actor who triggered the run, one for write access and one for being human. They apply in interactive mode (no `prompt` input) and automation mode (a `prompt` input) alike, and a rejection by either one fails the run.

- *The user lacks write access.* Issue and pull request events require the triggering user to have write access to the repository. To admit particular people without it, set `allowed_non_write_users` and also supply your own `github_token` input. Events with no authoring user, such as `schedule`, bypass this check.
- *The actor is a bot.* Bots are refused on every event unless named in `allowed_bots`, which prevents them from triggering Claude in a loop. Scheduled runs are included: GitHub attributes them to a repository user, usually the last one to change the `cron` schedule. List that account if it is a bot.

**The Claude GitHub App lacks a permission it requested.** An installation stays on its old permissions until the account owner, or an organization owner for an organization install, approves GitHub's prompt. If Actions access is moving from read to write, for instance, the app can only view runs and logs, not re-run workflows, until then.